**Design note: two Claude roles in Agent Skill development**

The most effective way to develop an Agent Skill, a set of `SKILL.md` instructions that Claude loads for a type of task, involves Claude itself in two roles. Claude A is the instance you work with to design and refine the instructions. Claude B is a fresh instance that has the Skill loaded and uses it on real tasks. The arrangement works because Claude models are able both to write effective instructions for agents and to identify what information agents need.

**Contributions.** Three parties each add something. Claude A identifies what an agent needs. You, the developer, supply domain expertise. Claude B exposes gaps through real usage. Refinement therefore rests on observed behavior instead of assumptions.

**Setup for Claude A.** No special system prompt is required, and neither is a skill about writing skills. Claude models handle the Skill format natively, so asking Claude to create a Skill yields well-structured `SKILL.md` content with the appropriate frontmatter and body.

**What to watch in Claude B.** Try a new Skill on related use cases and check three things: whether Claude B finds the right information, whether it applies the rules correctly, and whether it handles the task successfully.

**The path back.** When Claude B struggles or misses something, take the specifics to Claude A. A useful report names the failure and proposes a direction:

> When Claude used this Skill, it forgot to filter by date for Q4. Should we add a section about date filtering patterns?